Diego is a consultant moving a client's Claude Desktop settings from device profiles onto a central server, so that changes no longer require a profile push. After the move, most settings apply but several seem to have vanished.

In Claude Desktop on third-party (3P) deployments, that central server is a bootstrap server, and not every key may come from it. A key labeled "MDM only" in the configuration reference can be set only in an MDM (device management) profile or the local configuration file, and Claude Desktop ignores it in a bootstrap server's response. `bootstrapUrl`, `bootstrapEnabled` and `bootstrapOidc` are examples.

Diego checks each missing key for the label and puts those back in the profile. One stricter case matters on hand-configured machines: where a key's description says "MDM profile only", the local configuration file cannot set it either, which leaves the MDM profile as the single place.